The beehiiv connector is an integration listed in the Claude marketplace on claude.com. It links a user's beehiiv workspace to Claude, and its listing describes the aim in one line: "Connect your beehiiv workspace to draft, design, analyze, and more." Installation starts from the "Add to Claude" button on the connector's marketplace page, which opens in a new tab.